Several agents at a travel agency say that they have each blocked the same nuisance caller on their own Zoom Phone lines. The agency's support technician wants to review the account's figures on this, stop that number for everyone and then clear the figures.

Three Zoom Phone API operations apply. Two share a path for an account's inbound blocked statistics, and a third extends it:

```
GET    /phone/inbound_blocked/extension_rules/statistics
DELETE /phone/inbound_blocked/extension_rules/statistics
PATCH  /phone/inbound_blocked/extension_rules/statistics/blocked_for_all
```

GET lists the statistics (`ListAccountLevelInboundBlockedStatistics`), and DELETE deletes them (`DeleteAccountLevelInboundBlockedStatistics`). The PATCH call to `blocked_for_all` marks a phone number as blocked for all extensions, and its operation ID is `MarkPhoneNumberAsBlockedForAllExtensions`. The Phone reference of the partner-built Zoom plugin in anthropics/knowledge-work-plugins lists all three under the Inbound Blocked List tag and advises checking the API Hub operation page for exact scopes before implementation.